About 30 days is the typical window suggested both for answering an Illinois complaint and for filing an Illinois civil notice of appeal, though the clocks start at different events. Service starts the answer period (735 ILCS 5/2-602), while final judgment starts the appeal period (Illinois Supreme Court Rule 303(a)). The figures are unverified hints marked for confirmation in `legal-clinic/references/plausibility-bands/IL.md`, the placeholder Illinois file of the Claude for Law School Clinics plugin in Anthropic's claude-for-legal repository.